A customer typed an access token into a hosting company's support chat, which runs on the Claude API. The developer deleted the token from the messages, set `prefix_mismatch_behavior` to `"drop_block"` so requests would keep succeeding, and closed the ticket.

The cleanup is incomplete. `"drop_block"` makes the API drop thinking blocks that no longer match the history, but it leaves those blocks in the stored conversation. Each `thinking` or `redacted_thinking` block can repeat the removed text, and the developer can neither read nor edit what is inside.

After removing a secret, personal data or injected text, delete every `thinking` and `redacted_thinking` block after the first place the text appeared. Here that means every such block following the customer's message with the token. Had the text been in `system` or `tools`, all of the conversation's thinking blocks would have to go.